**Missed drops in a header-only monitoring pipeline**

A monitor that detects dropped thinking blocks by reading only the preserved-thinking diagnosis header will undercount. The Claude API sends that header on a best-effort basis and does not publish it, so every drop whose header failed to arrive goes unseen. Reliable detection reads the response body instead. The field to parse is `input_transformations`, which requires the `thinking-binding-controls-2026-08-01` beta on the request; without that beta, drops are silent.